The two-seat minimum for new Claude Team plans, which Anthropic announced on July 16, 2026, comes with two conditions. It applies when the Team plan is bought on claude.ai, and it applies in the locations where the Team plan is available. Within those conditions, a new Team plan can start with two seats, down from the five seats that were required before.